**Which defaults Claude Code 2.1.354 brought in**

A 1M context at $2/$10 per million tokens (Mtok) describes the Sonnet model that became Claude Code's default on most plans and providers in release 2.1.354: Claude Sonnet 5.6, or `claude-sonnet-5-6`. The Opus default changed in the same release to a model priced at $4/$20 per Mtok, also with 1M context, named Claude Opus 5.6 (`claude-opus-5-6`). One gap was noted in the Claude Code changelog: users of `bedrock-mantle`, the Mantle endpoint of Amazon Bedrock, could not yet reach either of them.